**`src/lib/transcript.ts` in the road trip planner**

`src/lib/transcript.ts` holds the single fold through which the road trip planner quickstart (anthropics/claude-quickstarts) renders its chat. Both history, shown at first paint, and live streaming state go through this same fold over the Managed Agent session's events. When a new event type should render, it is added to that fold and never to a second mapping.